Fatima runs long test investigations under WSL. One morning she tried to reopen a task and watched `opening… · esc to cancel` stay on screen indefinitely. Running `claude attach <id>` also waited without reporting an error.

Before Claude Code v2.1.247, this happened when a background session's terminal host process had died. Version 2.1.247 changed it on Linux and WSL, making such a session fail within seconds with the reason. In agent view (`claude agents`, research preview), an open that produces no output began ending after about ten seconds with a restart offer, and `Enter` on the row began restarting the session with its conversation. From the shell, `claude attach <id>` began reporting the cause and exiting.

With v2.1.247 or later, Fatima waits for the restart offer, presses `Enter` on the row, and continues the same conversation.